To embed a real Zoom meeting in a web page, the browser UI begins by fetching a signature from the backend. Three calls follow in a fixed order: `ZoomMtgEmbedded.createClient()` first, `client.init({ zoomAppRoot })` second, and `client.join({ signature, sdkKey, meetingNumber, userName, password })` last. The Zoom plugin for Claude, in its "Custom Meeting UI (Web)" guide, presents this sequence as the minimal architecture for Zoom Meeting SDK Component View.